A crossword app's developer lifted the freeze on his clue-generating agent and went looking for a debug log that a quiet session had written outside its `/workspace` volume. The log was gone, along with a background process that had been running beside it. He had assumed that a session doing nothing would be left alone.

That isn't how a pause works on a self-hosted Claude Managed Agents server. Pausing an agent ends the sandboxes of its sessions, and idle sessions are treated the same as busy ones. Unpausing lets the agent accept work again, but it doesn't return the sandboxes' processes, their logs, or any files stored outside a `/workspace` volume. Before the next pause, he counts those three things as losses in every session of the agent, whether active or idle.